Inference geographies on Claude Platform on AWS determine where model inference may run, and two are supported. US keeps inference within US data centers and carries a 1.1x pricing multiplier. Global lets inference route to any Anthropic-operated data center worldwide and is billed at standard pricing. On Claude 4.6 and later models, the `inference_geo` parameter selects the geography for a request.